**`client.messages.create` with automatic caching and a string `system`**

`client.messages.create` in the Claude API Python SDK accepts a top-level `cache_control` argument together with a system prompt written as an ordinary string. That pairing is automatic prompt caching in its shortest form: the string does not have to be wrapped in a list of content blocks, because the caching instruction sits on the request itself.

```python
import anthropic

client = anthropic.Anthropic()

response = client.messages.create(
    model="claude-opus-5-6",
    max_tokens=16000,
    cache_control={"type": "ephemeral"},
    system="You are an expert on this large document...",
    messages=[{"role": "user", "content": "Summarize the key points"}]
)
```